A sales inbox holds messages, and the application needs just two values from each: who wrote and at what address. Describing a name field and an email field is enough for `claude-opus-5-6` to reply with JSON containing them. Extraction works from images too. Categorizing content, producing structured reports and formatting API responses draw on the same Claude Platform feature, which is called structured outputs.